**`status_code` 400, 401, 403 and 404 end the retry loop**

`status_code` decides whether the Python reference client for Claude Managed Agents async tools gives up. When an `anthropic.APIError` has 400, 401, 403 or 404, it is re-raised. Other API errors, including ones without a `status_code`, lead to a 1-second sleep and a new connection, as does a stream that ends early. In this shortened loop, `handle` is the client's function that returns True at the end of the turn, and the history read is left out.

```python
while True:
    try:
        with client.beta.sessions.events.stream(session.id) as stream:
            if any(handle(event) for event in stream):
                break
    except anthropic.APIError as error:
        if getattr(error, "status_code", None) in (400, 401, 403, 404):
            raise
    time.sleep(1)
```